To move an Agent Skills integration on the Claude API off the beta response shapes, begin by no longer sending this header:

```
anthropic-beta: skills-2025-10-02
```

The migration is optional, since requests carrying the header keep working. SDK users make the change by leaving the beta namespace. Where C# or Go code says `client.Beta.Skills`, write `client.Skills`. Java and Rust code goes from `client.beta().skills()` to `client.skills()`, and PHP code goes from `$client->beta->skills` to `$client->skills`. In the other SDKs, `client.beta.skills` becomes `client.skills`.